The cold-start interview of Anthropic's `product-legal` plugin (claude-for-legal repository) can be paused by saying "pause," "stop" or "let me come back to this." The skill then has Claude write a partial configuration to `~/.claude/plugins/config/claude-for-legal/product-legal/CLAUDE.md` with this comment at the top:

```
<!-- SETUP PAUSED AT: [section name] — run /product-legal:cold-start-interview to resume -->
```

Unanswered fields get `[PENDING]` markers, which are distinct from `[PLACEHOLDER]`. When setup is run again, Claude is to offer to resume or start over, and it is not to re-ask questions already answered.